`~/.claude/channels/telegram/access.json` is the file in which the Telegram plugin for Claude Code keeps all of its access state. The `/telegram:access` skill commands work by editing this file. The plugin's server re-reads it on every inbound message, so a change made with one of those commands takes effect without restarting the server.